**Is there a downside to syncing memory more often on my self-hosted Claude Managed Agents worker? I haven't touched the setting yet.**

The cost is request volume. Left alone, `EnvironmentWorker` uses a memory sync interval of 15 seconds, reconciling the local memory store files with Anthropic's copy after tool calls and at most once per interval. A shorter interval narrows the period during which the local files can be stale, and in exchange the worker sends more requests to the memory store.

There is also a floor: 5 seconds is the minimum. Set the value with `memory_sync_interval` in Python (seconds), `memorySyncIntervalMs` in TypeScript (milliseconds) or `MemorySyncInterval` in Go (a duration).